Kenji writes the instructions for a furniture shop's assistant and has three new rules but no idea where each belongs. The commerce-architecture skill of the commerce-builder plugin, from anthropics/commerce-agents, sorts rules into three layers by when they apply.

A rule that matters while one call's arguments are being filled in goes in that tool's description, built by `build_tools` in each role's `tools/registry.py`. A rule for most turns goes in the static prompt, built by `build_static_system` in each role's `prompt.py`; this covers cart and checkout, the staged-write contract, presentation grammar, tool order and trust rules. A multi-step procedure that only a minority of requests need goes in a skill loaded on demand, under `shopping-agent/skills/` or `merchant-agent/skills/`. A rule the core journey needs on most conversations moves a layer down, so Kenji keeps most-turns rules out of skills and one-tool rules out of the prompt.